**I care about MCP security, but I can't sit in on calls. Is there some kind of roundup I can read to keep track?**

Yes. The MCP Security Interest Group, which is the first stop for security topics specific to the Model Context Protocol, produces a digest every month. It summarizes three things: the items that the group has routed to an owning group, the topics that remain open, and advisories. The digest runs on the same monthly frequency as the group's 45-minute forum call, but it has no meeting duration, since it is a summary and there is nothing to attend.